Luis manages a design studio and is writing a short note for his team about what a learning add-on for Claude actually contains. He notices one name twice and wonders whether he has miscounted. He has not. The AI School by MakeBox plugin in the Claude marketplace lists four components together: lesson-navigator, mentor-requests, project-starter and school-mentor. They handle lessons, requests to the human teacher, new projects, and onboarding with guidance along a personal learning path. A further entry, listed separately, is also named school-mentor and is described as a "Patient AI-school mentor for AI School by MakeBox", meant for guided sessions. In his note, Luis can list five entries under four distinct names, in addition to the Makebox AI School connection to school.makebox.ai.